**What happens in the Claude Agent SDK if I resume or continue but my session store has nothing for the session? Same in both languages?**

Only partly. When the `SessionStore` has nothing, the SDK runs under your real config directory rather than a temporary one, and the outcome depends on the option you passed:

- **`resume` (TypeScript and Python):** the ID is passed through to the Claude Code subprocess, which resumes the local transcript exactly as `resume` does without a store.
- **`continue: true` (TypeScript):** the SDK starts a fresh session.
- **`continue_conversation=True` (Python):** the SDK continues from the newest local session.

The continue options are where the languages diverge, which matters when porting code. Against an empty store, a Python app picks up the newest local conversation while its TypeScript counterpart starts over.